With an API key and a Foundry resource name in hand, a TypeScript developer can build a client for Claude on Microsoft Azure AI Foundry in one statement. The key comes from `process.env.ANTHROPIC_FOUNDRY_API_KEY`, and `'example-resource'` is replaced with the real resource name. Both values are passed to the `AnthropicFoundry` constructor from `@anthropic-ai/foundry-sdk`.

```ts
import { AnthropicFoundry } from '@anthropic-ai/foundry-sdk';

const client = new AnthropicFoundry({ apiKey: process.env.ANTHROPIC_FOUNDRY_API_KEY, resource: 'example-resource' });
```